A comic-book translation tool roughs out dialogue on Claude Sonnet 5.5 and refines wordplay on Claude Opus 5.5 in the same conversation. Each model has its own permanent prompt, and only the Opus requests include a rhyme-dictionary tool. Since neither setup ever changes, the developer expects no conflict.

Fixed is not enough here. Opus 5.5 was observed on 2026-10-14 to run the Claude API's prefix check on Sonnet 5.5's thinking blocks. That check requires what preceded a block to be unchanged, so a different `system` or tool set breaks it.

Any two models where one prefix-checks the other's blocks must receive identical `system` and `tools`. Per-model instructions go in an appended `role: "system"` message, or labeled in the shared `system` if the switch happens inside a tool loop. Any other model in the route can keep its own `system` and `tools`, unchanged across its turns.